**Invite, hold and decline compared**

The hiring-screener skill in Anthropic's Small Business plugin says three drafted messages are enough to answer every applicant for a job, which makes replying cheap. It treats those replies as reputation management rather than courtesy: an ignored candidate tells people, and in a trade in a mid-size town word reaches the person the owner hopes to hire next year.

| | Invite | Hold | Decline |
|---|---|---|---|
| Recipient | A candidate moving forward | A strong candidate who is not first in line | A candidate who is not moving forward |
| Character | Short; gets a time on the calendar and does not sell the job yet | Honest that they are still in it, with a date | Kind, prompt, honest, in that order |
| Contents | That they are moving forward; who, how long, in person or call; two or three specific times; anything to bring (license, references, tools) | That they are under consideration; roughly where things stand; a specific date by which they will hear | A clear no and thanks for their time, nothing else |

Only the hold message makes a dated promise of news, and the skill calls that date "the whole value of the message." The date goes on the calendar as part of sending, and the follow-up has to happen on that day, because a hold with a broken promise is worse than no message.

A decline needs no reason and should never carry an invented one. The skill's sample reads:

```
Hi Sam,

Thanks for applying for the service tech role, and for taking the time.

We're moving forward with other candidates for this one. I appreciate you
putting your name in.

Thanks, Ray
```